A Home Screen widget that Claude built for your iPhone or iPad (beta, on the Pro, Max, and Ultra plans) can keep spending after your plan's limit is used up, with the Claude app closed. Its answers and safety checks, along with any new widgets or changes, are charged to usage credits if those are on, and auto-reload may buy more if you switched it on. There are two ways to stop it. One is to delete the widget and look under Scheduled for its task. The other is to open Settings > Usage and switch off usage credits.